A leatherworker named Greta sells one belt on Etsy and has started making it in three lengths and two colours. The longest length uses more leather, so it needs a higher price, and she has a different number of each version on her shelf.

In the Claude plugin Variations & Personalization for Etsy, the skill for this is add-variations. It adds variations, which are options such as size, colour, material or style, to an Etsy listing. Every combination gets its own price and its own stock.

Greta's three lengths and two colours make six combinations, so the long brown belt can carry a different price and count from the short black one. The skill is used when a seller wants to add options, sizes, colours or different prices. The plugin shows the full grid before anything goes to the listing.